Imagine two evals for Claude API applications: in one, cases are tagged and `tags[0]` is present; in the other, the field is absent. An auditor picking cases to study closely treats them differently. The tagged set is sampled by stratifying across `tags[0]`, and the untagged set is sampled uniformly at random. Either way the draw is twenty to fifty cases, and those are the ones put through the per-case checks. This step is tier 2 of a case-set audit, the stratified sample for a close read.